An escape-room franchise runs a Claude Sonnet 5 agent many times a day to reset puzzles through a control panel made of a few oversized tiles. The developer wants to trim the fixed cost that every request carries.

Declaring the computer use toolset, `computer_toolset_20260801`, with its default member tools adds about 4,590 input tokens on Claude Sonnet 5. On the other supported models the figure is about 4,520. One member, `zoom`, lets Claude inspect a screen region at full resolution and is on by default. Switching it off through `configs` takes away about 410 of those tokens:

```json
{
  "type": "computer_toolset_20260801",
  "configs": {
    "zoom": { "enabled": false }
  }
}
```

On Claude Sonnet 5 that leaves roughly 4,180. The trade suits large tiles; for very small targets, keeping `zoom` enabled is a recommended fix for near-miss clicks.